**A refresh request body for a `billing:attribution` connection**

`grant_type` set to `refresh_token` renews a `billing:attribution` connection's tokens at `https://auth.claude.com/v1/oauth/token` in Claude Platform OAuth (beta). The body adds the current refresh token and client authentication, and it must not include `scope`:

```json
{
  "grant_type": "refresh_token",
  "refresh_token": "CURRENT_REFRESH_TOKEN",
  "client_id": "YOUR_CLIENT_ID",
  "client_assertion_type": "urn:ietf:params:oauth:client-assertion-type:jwt-bearer",
  "client_assertion": "JWT_FROM_YOUR_IDENTITY_PROVIDER"
}
```

Each refresh token works once. The response returns a new `refresh_token`, which takes the place of the one sent.